**Q: I'm defining a database table for thread metadata from Claude Managed Agents and planned to make agent ID and version required columns. Any reason not to?**

Make them nullable if your sessions use dynamic workflows. A workflow can define its own agent, called an inline agent, and a run thread using one has `agent.type` set to `"inline"`. That object has no `id`, no `version` and no `multiagent`. It does show the `name`, `description` and `system` that the workflow gave the agent, and its other fields describe what the agent runs with. A Python check on a thread dict:

```python
agent = thread["agent"]
if agent.get("type") == "inline":
    agent_id, version = None, None
```

Managed Agents is a beta feature, using the `managed-agents-2026-04-01` header.